# How to tie an uploaded file to its turn in Claude for M365 traces

These steps apply to a custom OpenTelemetry collector receiving spans from Claude for Excel, PowerPoint, Word, or Outlook. Custom collectors are available to Claude Enterprise organizations and to direct-provider deployments on Amazon Bedrock, Google Cloud Vertex AI, Microsoft Foundry, or an LLM gateway.

1. **Find the upload span.** Every uploaded file produces one `file.upload` span of SpanKind `CLIENT`. It is a root span, so walking down from the turn's `agent.query` span will not reach it. The add-in sends it with either sign-in.
2. **Narrow by session and time.** Use `session.id` and the timestamp to correlate the upload with a turn. `user.email` is present only when the user signed in with a Claude account or Claude for Government.
3. **Read the result.** `file.upload.success` is a Boolean, `file.upload.size_bytes` gives the size, and `file.upload.mime_type` gives the type the browser reported before the upload.
4. **Interpret the ID.** `file.upload.file_id` holds the Anthropic Files API identifier. A value made of `local_` and a random UUID means that the file stayed in the add-in. A failed upload has no ID.
5. **Confirm from the turn's side.** The `agent.query` span has one `file_upload` event for each file attached to the turn. Its `file_id` equals `file.upload.file_id` on that file's span.

The event also carries `content_category`, which is `image`, `document`, or `other`, and `mime_type`. Avoid matching on MIME type, because the event's value can differ from the browser-reported one. All three event attributes reach every collector that receives spans, regardless of which content categories that collector is sent.